**A round number chosen to avoid streaming**

Twenty thousand tokens is a large output budget that a Python developer can still request from the Claude Messages API in one plain call, with the whole response returned at once. The figure sits a little below the point, about 21k, where the Anthropic Python SDK starts to insist on a streamed request. That is why maximum-output code without streaming sets `max_tokens=20000`. Anything past roughly 21k has to go through streaming, which in Python is opened with `client.messages.stream(...)`.

```python
client.beta.messages.create(
    model="claude-opus-5-6",
    max_tokens=20000,
    messages=[{"role": "user", "content": prompt}],
)
```